**Does `DefaultAzureCredential` need extra configuration to get a token for Claude on AKS?**

*It's already a dependency in our pod, and I'd rather delete the raw HTTP call to Entra.*

You can delete it. On AKS with Entra Workload Identity, the Azure Identity client library reads the variables the webhook injects (`AZURE_FEDERATED_TOKEN_FILE`, `AZURE_CLIENT_ID`, and `AZURE_TENANT_ID`) and handles the Entra exchange itself.

Two things remain yours. Request the token from `DefaultAzureCredential` with the scope `api://<APP_ID>/.default`, where `<APP_ID>` is the client ID of the app registration representing the Claude API audience. Then supply that token to the Anthropic SDK through `identity_token_provider` in Python (`identityTokenProvider` in TypeScript). The Anthropic SDK takes over from there, exchanging the token at `POST /v1/oauth/token` and refreshing it.